**Q: Our team opened a big batch of GitHub pull requests this morning. PR Steward picked up the first bunch but skipped mine, and it left no comment. Is something broken?**

Not necessarily. PR Steward, the Claude Code feature that watches GitHub pull requests, may not start on another pull request when it has already started on many in your Claude organization within a short time. Post a new top-level comment that begins with the start command:

```text
@claude steward
```

Next, look for the `claude-pr-steward-watching` label on the pull request. If the label still doesn't appear after your comment, wait and comment `@claude steward` again later.